**Q: Can Zoom's live media feed handle contact center calls, or is it only for meetings and webinars?**

It can handle Zoom Contact Center Voice. The `zoom-rtms` skill, part of the partner-built Zoom plugin in the GitHub repository anthropics/knowledge-work-plugins, lists Contact Center Voice support among the March 2026 protocol changes to Zoom Realtime Media Streams (RTMS). That change extended RTMS to cover Contact Center Voice audio and transcript scenarios. RTMS is Zoom's WebSocket-based pipeline for sending live media to a backend without a participant bot. The skill adds that Contact Center Voice uses the same transport model as meetings, webinars and Video SDK sessions but has its own RTMS/ZCC Voice event family with product-specific payloads.